**Before a Rust project can register a bucket**

Registering, checking and attaching a bucket for Enterprise Frontier Safeguards (EFS, beta) customer-owned storage are Claude Admin API operations. In the Anthropic Rust SDK, the methods for that API have to be turned on before a program can call them. The requests also need an access token with the `org:admin` scope. Turning the methods on means enabling the SDK's `admin` feature:

```bash
cargo add anthropic --features admin
```